With an encoded string already in a variable and its format known, a Python program has everything needed to embed a picture in a Claude API request. The string goes under `"data"` and the format under `"media_type"`. Nothing is hosted or uploaded beforehand, as the image rides in the body of the request. The third key, `"type": "base64"`, identifies this as a base64 image source.

```python
image1_data = "iVBORw0KGgoAAAANSUhEUgAAAAEAAAABCAIAAACQd1PeAAAADElEQVR4nGP4z8AAAAMBAQDJ/pLvAAAAAElFTkSuQmCC"
image1_media_type = "image/png"

content = [
    {
        "type": "image",
        "source": {
            "type": "base64",
            "media_type": image1_media_type,
            "data": image1_data,
        },
    },
    {"type": "text", "text": "Describe this image."},
]
```